During code review at a ticket-resale marketplace, a pull request grants a new KMS key to all of the IAM roles that Anthropic assumes for the company's Amazon S3 bucket. The reviewer suspects that one role doesn't belong on the list and that the old key is still mentioned somewhere else.

Both suspicions are worth following up. For customer-owned storage with Enterprise Frontier Safeguards (beta), when roles created with your own tooling move to another encryption key, every role except `media-erasure` is allowed to use the new key. The change also has to reach the write conditions of the `transcripts` and `review` roles wherever those conditions name the key.

This edit is one step in a sequence. The External Storage is deleted first; afterward the key policy and the bucket's default encryption are updated, and the bucket is registered and activated again.